**Reporting Claude spend across linked organizations**

A company with several child organizations linked under one parent can see their combined Claude usage or cost in one report. This takes a `read:analytics` key created at the parent level, sent to either endpoint of the beta Usage and Cost Analytics API. Unless told otherwise, the API adds the children together in each row. To see them separately, pass `group_by[]=organization_id`; to include only some, list their IDs in `organization_ids[]`. A listed ID from outside the parent's children simply finds no match. Neither parameter is usable with any key other than a parent organization's.